**How do I start one of those Ralph loops in Claude Code? Do I need to open a separate shell for it?**

No separate shell is needed. The Ralph Loop plugin, which lives in Anthropic's `anthropics/claude-plugins-official` GitHub repository, provides a slash command, `/ralph-loop`, that starts the loop in the Claude Code session you already have open. A Ralph Loop is an iterative cycle in which Claude receives the same prompt again and again and keeps improving its work until the task is complete.

The command is defined in `plugins/ralph-loop/commands/ralph-loop.md`, and its description reads "Start Ralph Loop in current session". You run it once with your task:

```bash
/ralph-loop "Your task description" --completion-promise "DONE"
```